Keep one unarchived workspace available when you plan the removal of an end customer's user profile from Claude Platform. The workspaces that had the profile attached must all be archived first, and from then on no request passes through them. A cleanup script that has been working through one of those workspaces therefore needs to switch to another, still unarchived, for its final call, which is `DELETE /v1/user_profiles/{id}`.